A data analyst's Go agent reads log files for hours, and each request gets bigger than the last. He wants the history summarized automatically once it passes a certain size, and he worries that his check might fire again on the summary itself.

Compaction, which replaces earlier messages with a summary, handles this in the Anthropic Go SDK's tool runner. It needs the `compact-2026-09-04` beta in `Betas` (`anthropic.AnthropicBetaCompact2026_09_04`). He watches the input token count while iterating over messages:

```go
for message, err := range runner.All(ctx) {
	if err != nil {
		log.Fatal(err)
	}
	if message.Usage.InputTokens > 100_000 {
		runner.CompactBeforeNextTurn(anthropic.BetaCompactionConfigUnionParam{})
	}
}
```

The compaction response arrives in this same loop. Calling `CompactBeforeNextTurn()` while handling that message does nothing, so the threshold does not compact twice and he needs no extra guard flag.